**Q: Our Ubuntu machines can reach the internet now. How do we go from the offline Claude Desktop package back to the standard one?**

First remove your own apt source, if the device gets the offline package from a repository you host. Next add Anthropic's apt repository, so that `apt` checks the package's signature. Then install the standard package, and confirm if `apt` lists the change as a downgrade:

```bash
sudo apt update && sudo apt install claude-desktop/stable
```

Two things change afterward. Claude Desktop downloads its components from `downloads.claude.ai` again. And on Ubuntu 24.04 or later, tasks in the standard package need `virtiofsd` from the `universe` component of your mirror.